A freelancer who has logged invoices all year may want to know three things: how much came in overall, how it split across months, and which clients paid the most. Those answers can come from a single spreadsheet dashboard built on the existing records, even when the formatting drifted over the year. Claude builds that dashboard in a chat: upload the invoice data (dates, clients, projects and invoiced amounts) and it returns a tidied spreadsheet with a dashboard tailored to the business.